**Missing thinking summaries and a rejected zero in Claude Code settings**

A user who stopped seeing thinking summaries in interactive Claude Code sessions after release 2.1.89 was meeting a new default, which can be reversed by putting `showThinkingSummaries: true` in settings.json. That version also closed off a value that used to turn transcript persistence off without any notice. It now produces a validation error, and the value in question is `cleanupPeriodDays: 0`.